The `build-zoom-meeting-sdk-app` skill in the Zoom plugin of anthropics/knowledge-work-plugins says production web use of the Zoom Meeting SDK requires a backend. Its warning is "Never expose SDK Secret in client code," and signatures are therefore generated server-side. Its Node.js example is a `POST /api/signature` endpoint that reads `meetingNumber` and `role` and responds with the signature and `sdkKey`. The handler's first and last lines are:

```javascript
const { meetingNumber, role } = req.body;
res.json({ signature, sdkKey: process.env.ZOOM_SDK_KEY });
```